The events team at a museum plans everything in Slack. When someone needs help from Claude, they screenshot a thread, upload it elsewhere, and paste the answer back for colleagues. Half the context gets lost along the way, and the coordinator, Lucía, wants the help to arrive where the discussion is happening.

Claude Tag does that. It brings Claude directly into a Slack workspace, and using it is simple: tag Claude in any thread. The team can get help in channels and threads without the screenshot routine. It works in the other direction too, since Claude Tag lets a user bring Slack context into their Claude conversations.

Claude Tag is best for team collaboration, meeting prep and quick answers in context. For Lucía's team, that means tagging Claude in the thread about the gala seating plan and asking the question right there.